Mei runs operations for a chain of bakeries and has a developer testing a Zoom chat bot for shift notices. The bot has its address, yet nothing it sends goes out. The Zoom plugin's Team Chat troubleshooting guide, in Anthropic's knowledge-work-plugins repository, covers this case, "Bot JID appears but messages not sending", where the Bot JID is the bot's identifier in Team Chat. It names two causes: a wrong Bot JID format or an environment mismatch. The developer should first verify that the Bot JID has the form `<id>@xmpp.zoom.us`; the guide's example is `v1abc123xyz@xmpp.zoom.us`. Next, the developer should use the Development Bot JID for testing. Finally, the Account ID must match the account the bot belongs to.